Two kinds of excess are worth trimming in an MCP tunnel deployment on Claude Platform, a research preview feature. One is server scope: no MCP server should offer tools or data beyond what its job calls for. The other is network reach: cloudflared and the proxy should connect solely to what the tunnel network requirements list, a boundary set by host firewall rules under Docker Compose or by NetworkPolicy under Kubernetes.